Jorge builds a fitness coaching app on the Claude API and wants to tag each registered member with labels of his own: subscription tier, referral channel, preferred coach. None of the standard customer fields match, and he was about to cram them into the name.

The beta Create User Profile endpoint (`POST /v1/user_profiles`) has an optional `metadata` parameter for free-form key-value data attached to the profile.

```json
{
  "metadata": {
    "tier": "gold",
    "referral": "podcast"
  }
}
```

A profile takes at most 16 keys. Keys can be up to 64 characters and values up to 512 characters. Values must be non-empty strings, so a member with no preferred coach should have that key left out rather than sent as `""`, and a number such as a session count has to be written as a string.